**Q: I'm adding error handling around the Claude Tag call that updates a Slack workspace. Besides 403s, what not-found or conflict errors can come back?**

Three codes fall under those statuses for the Claude API's beta Update Slack Workspace endpoint, `POST /v1/organizations/claude_tag/slack_workspaces/{id}`. Each is the value of `error.details.error_code` in the response body:

- HTTP 404: `environment_not_found`
- HTTP 404: `slack_channel_set_up_environment_not_found`
- HTTP 409: `slack_channel_set_up_settings_conflict`

Since two codes share the 404 status, branch on the error code and not on the status alone. The 409 status has a single endpoint-specific code, `slack_channel_set_up_settings_conflict`. Add a fallback branch too, because this method can also return the Claude API's general HTTP errors.